How wide is the access you grant on an MCP server's authorization server for Claude Managed Agents? One identifier reaches every agent in a workspace, including ones made later: the ID of the workspace running the sessions. The other option names agents individually, and for a multiagent session it must list each one that calls the server, with inline agents taking the session agent's identity. Either the workspace ID or the agent IDs may be requested when you register for workload authorization grants, a Claude API beta available by request.